**Q: Lots of Claude Enterprise users, each needs a spend limit. Which API?**

Use the Admin API. In Claude Enterprise, the Admin API can be used for setting member spend limits at scale. Anthropic lists it among the cost controls in its webinar "Controlling Cost and Maximizing Value: Guidance for Enterprise Admins," alongside spend limits at the org, group and member level. The same webinar mentions two other APIs with different jobs: the Analytics API provides usage and cost data, and the Compliance API provides audit logs. The Admin API is the one it ties to setting member limits.